The monthly bill for a grocery chain's shopping assistant keeps climbing with traffic, and the engineering manager asks where the biggest saving is likely to be.

Anthropic's commerce agents guide, by Ali Shazal and Matthew Koen (September 2, 2026), names prompt caching as the largest cost-reduction candidate and says commerce traffic is well suited to it. Prompt caching lets a request reuse the opening part of an earlier request, called the prefix, at a lower price than fresh input. Writing to the cache carries a premium of roughly 1.25x, but a cached prefix pays for itself on its second use.

Volume works in the manager's favor. According to the guide, customer-facing applications with large volume can reach very high cache levels using the cheapest option, the default 5-minute cache expiration.